**Knowing whether more roles remain**

After listing an organization's roles with the Claude Compliance API, a client needs to learn whether records remain past the ones it received, and how to get them. The List Compliance Roles response answers the first question with the boolean `has_more`. It answers the second with `next_page`, whose value goes into the `page` query parameter of the next call to `GET /v1/compliance/organizations/{org_uuid}/roles`. Since `next_page` can be null, client code has to allow for that value as well as a string.